**How to turn on Claude's web search for a Team or Enterprise organization**

On Team and Enterprise plan accounts, web search (the feature that lets Claude search the internet for current information) is enabled at two levels: first the workspace, then the individual chat.

**Step 1: Enable it for the workspace.** An Owner or Primary Owner opens Organization settings > Capabilities and enables web search. The setting applies to the entire workspace, and it has to come first. Once it is on, every member of the organization can use the feature.

**Step 2: Switch it on in a chat.** Any member can do this while starting a conversation:

1. Click the "+" button in the lower left corner of the chat window.
2. Locate "Web search" in the dropdown and click it.
3. Look for the checkmark beside "Web search", which confirms that it is enabled.

**Step 3: Switch it off where it isn't wanted.** For chats that don't call for web search, click "Web search" a second time. The checkmark goes away, and the same clicks bring it back at any point.

**An exception.** The new Claude experience has no web search toggle, so steps 2 and 3 have nothing to click there. Claude searches the web when doing so helps.

**What else the toggle unlocks.** While "Web search" is on, a member can paste a specific URL and Claude can retrieve that page directly. This capability is called web fetch, and it gives Claude the full content of an article, blog post or other web page to analyze and discuss.